**Worked example: deciding who gets Claude Tag at Pluto**

Pluto, the example organization in Claude Academy's course on deploying Claude Enterprise, is four months into its rollout when it considers Claude Tag, a way of working with Claude inside Slack that is in beta on the Team and Enterprise plans. Pluto does what an administrator does for each new Claude product and runs three questions: "Who gets it?", "What does it carry?" and "Does it move risk?" This example follows the first one closely.

**The question.** "Who gets it?" repeats the access decision made for earlier surfaces. It has two parts: which groups' daily work calls for the product, and in what phase.

**The mechanism.** Claude Tag has two levers. Members receive it through Member Access, which works by role like any other Claude surface. Claude's access to Slack channels is picked channel by channel.

**The decision.** Pluto gave Claude Tag to the units whose work already runs in Slack threads. The surface went where daily work was already happening, not to every channel by default.

**How the other answers completed the plan.** Under "What does it carry?", Pluto's spend owner set Claude Tag's own limits alongside the existing caps. Under "Does it move risk?", the answer was yes, since in the beta as it stands Claude carries a channel's access whoever is speaking to it. Pluto kept the default that blocks Claude in channels with a guest present and left Claude Tag off for Payments & Trust, its regulated group, matching the tighter posture it holds for that group elsewhere. The risk owner signed the choice.